**Glossary: six names that appear when Claude uses tools**

These terms come up in Claude API requests and responses that involve tools. They fall into two groups, depending on where the work is carried out.

*Work done by the application*

- **User-defined tool.** A tool that the developer describes with a name, a description and a JSON Schema for its inputs. Claude can ask for it, but the application has to run it.
- **`tool_use` block.** The part of a response in which Claude requests a user-defined tool and supplies the input. The application executes the tool with that input.
- **`tool_result`.** The message that carries the tool's output back to Claude, after which the conversation continues.

*Work done on Anthropic's infrastructure*

- **Code execution tool.** A server-side tool that lets Claude run code in a secure, sandboxed container. Nothing is executed on the client, and no input schema is written. The whole definition, placed in the `tools` array, is this:

```json
{
  "type": "code_execution_20260120",
  "name": "code_execution"
}
```

- **`bash_code_execution`.** The capability that runs shell commands inside that container. It is not listed separately in `tools`, because declaring `code_execution` grants it automatically.
- **`text_editor_code_execution`.** The capability that creates, views and edits files in the container. It also arrives automatically with the `code_execution` declaration.

A quick way to sort the six: the first three describe a round trip through the developer's own code, while the last three describe something Claude handles once the two-field definition is in the request.